Before hard-coding a string such as `claude-sonnet-5-6` into a production service, a team may want to understand how Claude model names relate to versions, what an alias is, and how a pinned snapshot behaves. Claude Platform handles all three subjects, namely model IDs, aliases, and pinned snapshots, in a single place. The page to open is called "Model IDs and versioning", and its URL is https://platform.claude.com/docs/en/about-claude/models/model-ids-and-versions.